**Decision guide: which plugins should a security job flag?**

This guide covers the Plugins API for Claude Enterprise organizations. Each plugin reports `reach`, which summarizes how far its served version reaches (`remote`, `privileged`, or `contained`), and `content_scan`, that version's scan result.

**Start with three baseline tests.** Flag a plugin when any one holds:

- `reach` is `remote`, as when it declares an MCP server or a CLI.
- `content_scan.assessment` is `warn`, `fail`, or `unknown`.
- `content_scan.status` is `errored`, a state that carries no `assessment`.

**Should `warn` be dropped?** Only if you accept every failed scan that someone allows in claude.ai. The API can report such a scan as `warn`.

**Why does one `errored` plugin return every night?** When its `reason` is `null`, that state lasts as long as the compliance configuration that prevented the scan. The `errored` test catches it on each run.

**Do you need a stricter job?** Add either test or both:

- Flag any `reach` other than `contained`. This brings in `privileged`, `null` (unclassified), and values introduced later.
- Flag a `null` `content_scan` or a `null` `content_scan.assessment`, meaning no completed scan is reported. Where content scanning is off, this can flag every plugin.

**What happens to a flagged plugin?** Download its served archive:

```
GET /v1/organizations/plugins/{plugin_id}/versions/{served_version_id}/content
```

For an unserved version that meets one of your tests, put its ID in that position. Files in a version never change, so a reviewed version needs another look only if its `content_scan` has changed. To take the plugin away from members meanwhile, choose between two options: a reversible one for organization-owned plugins and a permanent one.